`/marketplace/app/event_subscription` is a Zoom Marketplace API path that accepts three HTTP methods, per the endpoint inventory in the Zoom plugin from Anthropic's knowledge-work-plugins repository. POST creates an event subscription. GET gets a user or account event subscription. DELETE unsubscribes an app event subscription. The path uses the singular `app`, and the operation IDs are shown beside each call.

```
POST   /marketplace/app/event_subscription   createEventSubscription
GET    /marketplace/app/event_subscription   getUserEventSubscriptions
DELETE /marketplace/app/event_subscription   unSubscribeEventSubscription
```